**Q: To run example-command from the Claude Code example-plugin, I type a slash, the name, then my arguments. Yes?**

Yes. The example-command skill in Anthropic's anthropics/claude-plugins-official repository is a user-invoked skill, which means the user calls it as a slash command and puts any arguments after the command name. Its usage examples show one call with a single argument and one with two:

```
/example-command my-argument
/example-command arg1 arg2
```

Those two forms line up with the hint in the skill's frontmatter, `argument-hint: <required-arg> [optional-arg]`, which shows one required argument and one optional argument.